**Decision guide: optional, nullable, or required with a default?**

Every property in a structured outputs schema that might lack a value needs one of three treatments. Structured outputs constrain Claude's JSON responses and the inputs of strict tools (`strict: true`) to a schema. The trade-offs below hold for Claude Mythos Preview and models with a version number of 5.5 or lower.

**Choose required with a default when a reasonable default always exists.** List the property in `required` and have Claude write the default explicitly. This is the preferred direction when a request hits the optional-parameter limit or returns `Schema is too complex for compilation.` The API compiles schemas into a grammar, and each optional parameter roughly doubles a portion of its state space.

**Choose required and nullable when the input may lack the value but losing it is unacceptable.** Use a type array such as `"type": ["string", "null"]`. The price is one slot from the allowance of 16 union-type parameters, meaning those that use `anyOf` or type arrays.

**Choose optional when the property can be left out.** Two costs follow:

- Anything absent from `required` counts toward a cap of 24 optional parameters per request. The cap covers all strict tool schemas and JSON output schemas together, so four strict tools with six apiece reach it.
- Claude 5.5 and earlier models write properties in the order listed and can't revisit one they skipped. An optional `notes` placed ahead of required `name` and `email` is gone once Claude begins with `name`, even if the input has notes, and the request still succeeds.

Optional properties belong at the end of the list, after every required one.